**Q: I saw LaunchNotes mentioned alongside Claude plugins. Is that some unofficial thing people pass around, or is it actually listed somewhere?**

It is listed in the Claude plugin marketplace, at claude.com/marketplace/plugins/launchnotes, and the listing is marked "Anthropic verified." The listing describes the plugin as a way to bring LaunchNotes into your AI assistant, so that launch work can happen there. The tasks it names are drafting announcements, turning feedback into roadmap items, and recapping how launches land. The marketplace page also includes a "View source" link for the plugin's source, which you can open to look at the plugin before you use it.